**The `claude_tag.slack_channels` namespace in Python**

`client.beta.organization.claude_tag.slack_channels` is where the Python SDK places channel removal for the Claude Tag API (beta, Claude Enterprise organizations only). Its `delete` method accepts a channel's `slch_` ID and returns an object carrying `slack_channel_id`:

```python
client = anthropic.Anthropic()

deleted = client.beta.organization.claude_tag.slack_channels.delete(
    "slch_011CZkZmRt4vNq8sHbYw2KdX"
)

print(deleted.slack_channel_id)
```

There is no undo, and the API usually refuses the call while Claude is on in the channel.